**A Claude feature limited to Team and Enterprise**

Paying for Claude on Pro, Max, or Ultra gives access to Cowork and Research, yet one feature covered in the Claude 101 course on Claude Academy stays out of reach on those plans. Trying it takes a Team plan or an Enterprise plan, and Free accounts do not have it either. The feature with this narrower requirement is Enterprise Search.